**Strict tool use with Claude in Java**

*We've shipped on the non-beta client for a while and I'd rather not migrate imports. Would adopting strict tool use force us onto the beta endpoint and `BetaTool*` classes?*

It would not. Strict tool use is non-beta in the Claude API Java SDK, so your requests stay on `client.messages()`. The two types you work with are `Tool` and its nested `Tool.InputSchema`, which describes the tool's input.

Your imports remain in `com.anthropic.models.messages`, including `MessageCreateParams`. The `BetaTool*` classes sit in `com.anthropic.models.beta.messages` and go with `client.beta().messages()`, and strict tool use does not require that path.